A mobile developer has installed Claude Code, and his company pays for Claude Enterprise. He has been assigned a seat that includes Claude Code, but he doesn't know how the tool in his terminal will learn that he belongs to the company's plan, and he is about to ask IT to attach his seat by hand.

The link happens through sign-in. He starts Claude Code from the terminal:

```bash
claude
```

When asked for a login method, he chooses "Claude account with subscription". He then authenticates through Enterprise SSO, the company's single sign-on, using his corporate credentials. Once authentication succeeds, his seat subscription is linked to Claude Code automatically. The seat type matters: Premium seats on legacy seat-based plans include Claude Code, as do Chat + Code and Claude Enterprise seats on usage-based plans, while Standard and Chat seats do not.